**Q: I've run long social calendars before, and I assume that if I tell Claude one caption sounds off, the canva-creator skill treats that as a one-caption problem and carries on as before. True?**

Not quite. The canva-creator skill in Anthropic's Small Business plugin gives that feedback a wider role. When the owner flags a voice mismatch on any caption, the skill has Claude re-read that caption and flag it as the recalibration point for the remaining drafts.

The skill also sets two preventive steps against voice drift, the slide into generic marketing copy over a long run of captions. Before drafting, Claude is to anchor on 2–3 voice markers from the brief, for example "casual, friendly, uses light humor". It is also told to re-read the first draft caption before writing each new one.